The roadmap for a film-location scouting app now includes research agents with sessions and stored memory, alongside the plain Claude calls that caption photos. The current AWS role can call the model but is refused when it creates a session. On Claude Platform on AWS, that is the limit of `AnthropicInferenceAccess`, which grants no Claude Managed Agents write action.

Attach `AnthropicLimitedAccess` instead. It contains all `AnthropicInferenceAccess` actions plus every Claude Managed Agents action: agents, sessions, environments, vaults, memory stores, webhooks and self-hosted environment work. Two details matter before switching. It allows `AssumeConsole`, the action for opening the Claude Console, only under a condition. It also carries the `Get*` and `List*` wildcards, which give read access to content in every workspace.